A workshop facilitator wants a small tool beside the video during her sessions, one that works with breakout rooms, invitations and recording. The developer she hired needs to decide which part of Zoom to build for first.

The Zoom Apps SDK reference in the partner-built Zoom plugin, in Anthropic's knowledge-work-plugins repository, describes `inMeeting` as the primary and most common running context, a running context being the place in the Zoom client where an app is loaded. In `inMeeting`, the Zoom App appears as a sidebar panel during a meeting. All meeting APIs are available there, along with sharing, invitations, breakout rooms and recording, which covers what the facilitator asked for.

The developer confirms the context using the response from `zoomSdk.config()`:

```javascript
if (configResponse.runningContext === 'inMeeting') {
  const meeting = await zoomSdk.getMeetingContext();
}
```